Picture one service on Claude Platform that reports on an organization and also sends messages to Claude, using API keys for both jobs. The message-sending part authenticates with a Developer API key. The reporting part, which talks to organization APIs such as the Admin API or the Compliance API, uses a different kind of key, one that can't call Claude at all. That second kind is the Admin API key.